Late in an on-call shift, Mei wants a quick look at the container her support agent uses for its notes. She has a terminal, an Anthropic API key and the container's ID, and no wish to write a program.

One curl command against the Claude API does it. The beta Retrieve a Memory Store endpoint returns a memory store, which is a named container for Claude Managed Agents memories. Mei sets `MEMORY_STORE_ID` to the `memstore_...` ID and `ANTHROPIC_API_KEY` to her key, then runs:

```bash
curl https://api.anthropic.com/v1/memory_stores/$MEMORY_STORE_ID \
    -H 'anthropic-version: 2026-10-21' \
    -H 'anthropic-beta: agent-memory-2026-07-22' \
    -H "Authorization: Bearer $ANTHROPIC_API_KEY"
```

The key travels as a bearer token in the `Authorization` header, inside double quotes so that the shell expands the variable. A 200 response returns the store as JSON.